Nayid Orozco of Prosper Global said country teams hold the deepest knowledge of the contexts they work in, and that giving them Claude lets them do their own analysis instead of waiting on headquarters. Orozco described the result as more direct program action, more data-driven decisions, and a more organic approach to adaptive management that moves from traditional top-down models toward locally led action. In Orozco's view, this shift matters more than any single efficiency gain.